**Q: I saw Swift LSP marked "Verified" in the Claude marketplace. That means Anthropic checked who the developer is, right?**

That's correct. Swift LSP, the marketplace plugin that gives Claude Swift code intelligence through SourceKit-LSP, carries the Verified developer tier. The marketplace explains the label this way: "Verified plugins come from developers whose identity Anthropic has verified." So the tier is a statement about the developer's identity. If you are browsing for the plugin rather than searching by name, Swift LSP is listed under two categories, Engineering and Code, and both appear on its page alongside the Verified tier.